**Q: A few people on my team want Claude in Chrome, but our Claude Enterprise organization has HIPAA enabled and it seems to be off. Who can change that?**

An Owner can. Claude in Chrome is off by default in Claude Enterprise organizations that have enabled HIPAA, and an Owner turns it on in **Organization settings > Claude in Chrome**. The feature is available to use, but sending data to third parties through it isn't covered under Anthropic's Business Associate Agreement (BAA). Responsibility sits with the administrators who enable it: they must ensure their workforce uses Claude in Chrome in compliance with applicable legal obligations.